**`inference_geo`: agent level, session level, then fixed**

`inference_geo`, the pin on the geography serving model requests in Claude Managed Agents, has two control points. The first is the agent's `model` object. The second is a `model` override at session create, which sets or clears the pin for that one session: including the key sets it, and omitting the key clears it. After the session has been created, its pin can't change for the rest of its lifetime.

```json
{"id": "claude-opus-5-6", "inference_geo": "global"}
```